Marcus's team routed Claude Code traffic through a gateway. His shell exported the gateway's address and an API key, yet the jobs he sent off to run unattended kept the key and lost the address.

Those jobs were background sessions dispatched from agent view (research preview). Claude Code v2.1.203 fixed the mismatch: a gateway `ANTHROPIC_BASE_URL` exported in the dispatching shell began reaching the sessions dispatched from it. Two conditions applied. The sessions had to be dispatched into that same directory, and the supervisor, which starts and restarts session processes, had to share that gateway environment.

```bash
export ANTHROPIC_BASE_URL="https://gateway.example.com"
claude agents
```

The same release began applying the dispatching shell's `PATH` to each session's worker process. In v2.1.211, waking a stopped session by attaching or replying from its directory forwarded the gateway URL again under the same conditions.